Reviewers at a bike shop's support team keep asking whether the rewritten prompt for their Claude email-triage bot really beat the old one, and the developer has only a gut feeling to offer. Claude Platform's hillclimb eval report answers with a `PairedDelta`, part of the v2 state schema for `state.json`, the file that an adapter hands to the renderer of `report.html`. It has five fields:

```json
{ "mean": 0.12, "ci_lo": 0.04, "ci_hi": 0.20, "n": 60, "significant": true }
```

`mean` averages the per-case differences, `variant_mean - ref_mean`. `ci_lo` and `ci_hi` bound a Wald confidence interval over those differences. `n` counts only the cases present in both variants. `significant` is true when the interval excludes zero, as 0.04 to 0.20 does. The renderer uses that flag to gate cell heat-tinting, so results within noise stay neutral.